Claude Platform on AWS shares its OpenTelemetry coverage with the Claude API, entry for entry. Managed Agents has the status Available on all models, and the Messages API has that same status and model range. OpenTelemetry records a request as a trace made of spans, each span being one step such as a model request or a tool use. This parity does not extend to Amazon Bedrock or Amazon Bedrock (bedrock-runtime), where the Messages API is the only API listed.